An insurance-claims startup uses Claude Platform on AWS. Its product has a simple summarizer that calls the Messages API and a longer-running investigator built on Managed Agents. The lead engineer wants one request-timing function on both and asks how mature the support is.

SDK middleware, the Anthropic SDK hook that runs your code around each request and response, covers both at different stages. For the Messages API it is available. For Managed Agents it is in beta. All models are supported in either case. The same statuses hold on the Claude API and on Claude Models on Google Cloud (Anthropic managed).

In TypeScript, the function goes in the `middleware: [first, second]` list at client creation and forwards with `next(request)`. For the investigator, it times the client's calls to the Managed Agents API and not the model calls inside the agent's loop.